**What decides a request after its Claude Tag Bundle Domain is gone**

When the entry that allowed or blocked certain requests in a Claude Tag Bundle is removed, the outcome for those requests falls to whatever else covers them. This applies to an entry that allowed requests and to one that blocked them. Such an entry is known as a Bundle Domain, and an organization removes it with a `DELETE` request:

```
DELETE /v1/organizations/claude_tag/bundles/{bundle_id}/domains/{domain_id}
```

Anthropic's beta Organization API calls this operation Delete Bundle Domain.